Mei is a backend developer who often gets pulled into outages twenty minutes after they start. She scrolls a long chat thread to catch up, helps write the patch, and then someone still has to write up what happened.

The incident demo that Anthropic described for its webinar "Claude Tag on-call", scheduled for Oct 15, 2026, touches all three chores. Claude Tag is Claude in Slack as a teammate, with people approving every action. In the demo, after an alert fires in the channel, Claude drafts the fix as a pull request, a proposed code change that a person merges. It briefs a responder who joins late, which is the position Mei is usually in. It also has a draft of the postmortem, the written review of the incident, waiting. The fix and the postmortem both arrive as drafts.